The `max_tokens` setting appears on the list of fields that a resuming request in Resumable Messages (beta) is allowed to alter. One combination calls for leaving it fixed: Claude Models on Google Cloud (Google managed), prompt caching, and the Python, Go, Java, or PHP SDK. In that case, one value should serve the entire turn, in place of ordering the request fields. Each SDK spells the setting its own way:

| SDK | Name |
| --- | --- |
| Python | `max_tokens` |
| Go | `MaxTokens` |
| Java | `.maxTokens()` |
| PHP | `maxTokens` |